**Is `allOf` banned in Claude structured outputs?**

*Someone told me to strip it out everywhere. True?*

That overstates it. `allOf` is supported, with two uses that return a 400 error:

1. The schemas inside it conflict, for example one says `"type": "string"` and another says `"type": "integer"`.
2. It lists two or more schemas, and one of them directly contains `$ref`, `anyOf`, or `allOf`.

So an `allOf` that pairs a `$ref` with a second schema fails under the second rule, even if the two don't conflict. Rewrite only the occurrences that match one of these cases. JSON outputs and strict tool use share these limitations, and some rules differ on Claude 5.5 and earlier models.